Nothing has alerted in weeks, yet Sofia suspects that her nightly review agent remembers less of its earlier findings than it once did. She wants a number to check instead of a hunch.

The Claude Cookbook's scheduled repository reviewer, a Python recipe on the Claude Agent SDK, supplies one. Every follow-up run resumes the prior session and prints a `RESUME-LINK` line that includes a `recalled_findings` count. A steady count together with `same_session=True` means continuity is working. When the count drops off, the session has degraded and it is time to reset.

A gradual collapse prints no marker. `RESUME-LINK-BROKEN` appears only when the link breaks outright: the session was lost, the echo was lost, or recall hit zero. Sofia therefore sets a threshold on `recalled_findings` in her own alerting. When it trips, she deletes `.last_review_session` beside the script, and the next run rebuilds the baseline cold.